To count how often Claude calls run out of time, the developer of a screenplay-coverage service tallies 504 responses. The number looks low next to the complaints about full-length scripts failing.

The tally misses cases because the Claude API marks timeouts with the error type `timeout_error`, and that type isn't tied to one status. A 504 means the request timed out while processing. The same type also comes with other status codes, for example a 500 when a request reaches the server's time limit before the response starts. Counting by the `type` value inside the response's `error` object catches all of these.

For long-running Messages API requests like these script reviews, the fix is the streaming Messages API. A streamed response can still fail after its 200 status has been returned, and the SDK doesn't retry an error in a stream.